The `invite` object represents one invitation to a Claude Enterprise (claude.ai) organization in the Admin API. It carries `type: "invite"`, an `id` that starts with `invite_`, and the fields `email`, `role`, `invited_at`, `expires_at`, `accepted_at`, `status` and `rbac_group_ids`. Right after creation, `status` is `"pending"` and `accepted_at` is `null`. The server assigns `expires_at`, and the caller doesn't supply it.

```json
{
  "type": "invite",
  "id": "invite_01QrStUvWxYzAbCdEfGhIj",
  "email": "newhire@example.com",
  "role": "managed",
  "invited_at": "2026-07-06T16:20:11Z",
  "expires_at": "2026-07-27T16:20:11Z",
  "accepted_at": null,
  "status": "pending",
  "rbac_group_ids": ["rbac_group_01UvWxYzAbCdEfGhIjKlMn"]
}
```